The harness in Claude Managed Agents (beta) supplies the grader, the evaluator that checks an agent's artifact against a rubric of scoring criteria. Provisioning is automatic and happens when you define an outcome, a session's target result, so there is nothing for a developer to set up. The grader gets a context window of its own, apart from the main agent's, to keep the agent's implementation choices from influencing the evaluation.